**Briefing: the Helium 10 plugin for Claude**

Helium 10 has a listing in the plugins section of the Claude marketplace, under the line "Access your Helium 10 data directly in Claude." The listing names three kinds of work that a user can do with that data from inside Claude:

1. Query keyword and ASIN data, where an ASIN is a product identifier.
2. Analyze campaign performance and profitability.
3. Extract insights from listings and rank tracking.

**Eligibility.** An active Helium 10 Diamond plan is required. Accounts on lower Helium 10 tiers are not supported, so the plan level is the first thing to confirm before choosing "Add to Claude" on the listing.

**Keyword tools.** The plugin's functions are published as a list of named tools. Five of them carry "keywords" in their names and correspond to the keyword, ASIN and rank-tracking work described above:

- `analyze_keywords`
- `get_keywords_by_asin`
- `get_keywords_by_keyword`
- `get_keywords_new_suggestion`
- `get_keywords_rank_history`

The names show two starting points for a keyword lookup. `get_keywords_by_asin` is named for a lookup by ASIN, while `get_keywords_by_keyword` is named for a lookup by keyword. Rank tracking appears in the name `get_keywords_rank_history`, and new suggestions in `get_keywords_new_suggestion`. The remaining tool, `analyze_keywords`, is the only one of the five that begins with "analyze" instead of "get".